Trainees in a salary-negotiation simulator can rewind to any earlier round and try a different counteroffer. The developer saved the response `id` from every round, expecting to pick up from an old one.

Message threads, the Claude API beta (header `message-threads-2026-08-12`) that the simulator uses to send only new messages, don't support that. A thread is append-only, and each response `id` can be continued once. The next request always points `previous_message_id` at the latest response.

Rewinding is a branch, and branching or editing an earlier message takes a new thread. The app takes its own saved messages up to the chosen round, adds the new counteroffer, and sends that full conversation with `system`, `tools` and `"thread": {"type": "create"}`. Later turns continue from the new response `id`.

The same step applies when a tougher opponent needs a different `system`, `tools` or `model`: a create request carries the new values.